The diff review template of the playground skill in anthropics/claude-plugins-official lists four interactive features for its diff viewer. A hover hint shows a "Click to comment" tooltip when the pointer is over a line. A comment indicator places a 💬 badge on lines with saved comments. A toast notification reading "Copied to clipboard!" gives feedback on copy. Previously saved comments can also be edited.